**Choosing an identifier to connect follow-up requests in traces**

An application sends Claude an opening request and two follow-ups through the Anthropic SDK, and you want the three OpenTelemetry spans recognized as one conversation. Give the calls a shared identifier, which shows up in `gen_ai.conversation.id`. Pick a value that contains no secrets and no personal data, because it is exported even in the default `metadata_only` content mode, just as it is in `content` mode. The option that carries the identifier is `conversation_id`. It defaults to none, and there is no listed environment variable for setting it.